A nightly job is supposed to send one test question to a bird-identification agent and save the answer. Its author copied the chat command that she uses at her desk, but the job runs with nobody at a keyboard and no terminal attached.

The command she copied, `ant beta:sessions connect`, chats with a Claude Managed Agents session and needs an interactive terminal. Without one, the exchange splits into two `ant` CLI commands. `ant beta:sessions:events send` sends the message to the session, and `ant beta:sessions:events list` reads the reply.

Her agent runs on a self-hosted Claude Managed Agents server, so the job also has to set `ANTHROPIC_BASE_URL` and `ANTHROPIC_API_KEY`. If its shell doesn't keep variables between commands, it sets them again in each `ant` command. Without them, `ant` calls the hosted service.